**Recent turns vanish after my background summary lands**

*I moved my Python compaction call to a thread and kept the old line that overwrites `history` with the returned message. Claude now seems to be missing the last few exchanges.*

That line suits the regular compaction loop, which waits for the summary and replaces the whole history. In background compaction (Claude API beta, `compact-2026-09-04`), turns are appended while the summary is written, and overwriting everything deletes them. Replace only the leading messages that the request held:

```python
def swap_in(history, summary, sent):
    if summary.stop_reason == "compaction":
        history[:sent] = [{"role": "assistant", "content": summary.content}]
```

`sent` is `len(history)` captured when you submitted the request, and `summary` is its response. The slice assignment leaves everything from index `sent` onward in place, after the compaction block.